**I'm new to the Zoom Video SDK for Web. How does my app find out that someone got dropped from the session?**

Listen for `connection-change`, the Session-category event that fires whenever the connection state changes. The event-handling guide in the partner-built Zoom plugin (in Anthropic's knowledge-work-plugins repository) says to always handle it, because it is essential for detecting disconnects. The payload carries a `state` and a `reason`, and the guide's example handles the states `'Connected'`, `'Reconnecting'`, `'Closed'` and `'Fail'`.

```javascript
client.on('connection-change', (payload) => {
  const { state, reason } = payload;
  if (state === 'Closed') {
    console.log('Disconnected from session', reason);
  }
});
```